A developer advocate at an open-source company needs to know what programmers are saying about a recent release, but the feedback is scattered across more sites than one person can read. Jess Yan's developer sentiment monitoring agent, built on Claude Managed Agents and described in "Product development in the agentic era," handles this problem for her. It is equipped with the pre-built web search tool and guidance on focus areas. It scans a specific list of domains for the latest developer feedback and reports back on common themes. Since there is so much content to analyze, the agent fans out the research to multiple agents working in parallel, waits for their results, and then synthesizes the findings. Yan is the product manager for Managed Agents.